Two versions of a Claude-powered airport information kiosk show nearly the same latency in the eval report, yet the operator's complaint concerns the slowest answers and the agreed yardstick is the 95th percentile.

The latency column in an eval hill-climb report is a mean, so it cannot settle a comparison at a percentile. The percentile has to be computed from the per-task `latency_s` values in each configuration's `results.jsonl`, for example in Python:

```python
import json
import statistics

with open("results.jsonl") as f:
    waits = [json.loads(line)["latency_s"] for line in f]

p95 = statistics.quantiles(waits, n=100)[94]
print(p95)
```

The developer runs this for both versions and compares the two percentile values instead of the report's means.